**asset-comps: rules for missing Level 1–2 data**

The asset-comps skill in Anthropic's anthropics/life-sciences repository forbids placeholder text such as TBD or Unknown for the efficacy and safety data of Level 1–2 (marketed and late-stage) competitors. Writing "Not publicly available" is allowed only after checking the canonical source and running at least one search aimed at disproving the claim, as the anti-fabrication protocol and Absence_Claims in `00-research-standards.md` require. Only after those steps does the item count as researched rather than as a gap.